**Focused schemas for Claude Agent SDK structured outputs**

A focused schema is a JSON Schema kept simple, and using one helps avoid structured output errors in the Claude Agent SDK. Schemas that are deeply nested and contain many required fields are harder for the agent to satisfy. Begin with a simple schema in `outputFormat` (TypeScript) or `output_format` (Python), then add complexity as the need arises. A schema too complex for the task is one of the typical reasons generation of valid JSON fails.